**Exercise: plan a settings report with the Claude Tag API**

*Scenario.* You are building a report on how Claude Tag, Claude's Slack teammate role, is configured. You call the Claude Tag API (beta, Claude Enterprise organizations only) over plain HTTP. A workspace stores the instructions "Keep answers brief." One of its channels returns this fragment:

```json
"settings": {
  "enabled": null,
  "instructions": "Answer in the language of the question.",
  "model": null,
  "environment_id": null,
  "guest_policy": null,
  "reply_mode": null
}
```

*Questions.*

1. Which beta value must your requests include?
2. Why is "Keep answers brief." absent from the fragment?
3. Does the channel's text displace the workspace's text?
4. Which field identifies the origin of a stored value?
5. What should the report cover to describe access to tools?

*Answers.*

1. Send `experimental-claude-tag-2026-10-21` in the beta header of every request. Had you used the SDK or the `ant` CLI, it would be sent for you.
2. A channel's `settings` shows only values stored on that channel. Inherited values are excluded.
3. It does not, because channel instructions add to workspace instructions. Other settings inherit by their own rules. For instance, Claude can be turned on in a channel whose workspace keeps it off.
4. The `sources` field names the level behind each stored value.
5. Cover the Claude Tag Bundles, the named sets of tool access that the API attaches to a channel or workspace. A Bundle's instructions, GitHub repositories, loaded plugins, service credentials, and allowed or blocked domains can all be changed through the API.